`claude-haiku-4-5` is an alias on the Claude API, one of the shorter names available for the Claude 4.5 models. An alias points to the most recent dated snapshot for its minor version. It stands in for a full dated model ID such as `claude-haiku-4-5-20251001`. The guarantee that a model ID stays pinned to one constant model version does not apply to these aliases.